Setups that relied on sending a gateway token and a Claude API key together still work in C# v13 and Go v2, provided the token stays as the credential and the key travels as a manually added `X-Api-Key` header. One credential per request is what the Claude API expects, so have the gateway drop its `Authorization` header before it passes the request on. In C# the pair of settings is `AuthToken` and `ExtraHeaders`. In Go it is `option.WithAuthToken` and `option.WithHeader`:

```go
client := anthropic.NewClient(
	option.WithAuthToken(token),
	option.WithHeader("X-Api-Key", apiKey),
)
```